Everything learned while triaging an inbound demand letter ends up in one Markdown document: the demand itself, the facts alleged, the legal basis cited, the sender's threats, a cross-check against the matter portfolio, a merit assessment, response options, deadlines and immediate actions, all under a work-product header that the plugin config determines. That document is `triage.md`, which the `/demand-received` skill of the litigation-legal plugin in Anthropic's claude-for-legal repository saves at `~/.claude/plugins/config/claude-for-legal/litigation-legal/inbound/[slug]/triage.md`.